The Revnu connector for Claude, which connects to the Revnu AI growth agent, includes tools for leads, a blocklist and workflows. Its four lead tools are `lead_get`, `lead_note_add`, `lead_update` and `leads_list`. Its three blocklist tools are `blocklist_add`, `blocklist_list` and `blocklist_remove`. Its two workflow tools are `workflow_delete` and `workflow_pause`. All nine appear in the connector's Claude marketplace listing.